**Q: I'm nervous about linking an app to my Claude widget on Android. Could a stray thumb delete something or fire off an email?**

There are safeguards, though they describe the normal case rather than a guarantee. A custom Claude for Android widget normally changes things in a connected app only after you tap it. For a delete or a similar action, it usually shows "Tap again," and the action runs on the second tap.

In some cases the Claude app goes further, showing the details and asking you first. Examples are before it sends an email or a message, and when the widget also uses Claude. Custom widgets are in beta on the Pro, Max, and Ultra plans.